# Exercise set: predict the API's answer

Each problem describes a `POST /v1/messages` request that uses Message Threads, the beta feature (header `message-threads-2026-08-12`) in which the server briefly stores a conversation so that a continue request sends only new messages. Predict the outcome before reading the answer.

**Problem 1.** A continue request on a long thread also sets the `compaction` parameter.

*Answer:* A 400. Threads don't support compaction, and compaction on demand is unavailable on any request that has `thread`.

**Problem 2.** A request with `thread` leaves the `compaction` parameter unset, but it sends a `compaction` block together with the `compact-2026-09-04` beta header.

*Answer:* Also a 400. To get a shorter conversation, write the summary in your own code and send it as an ordinary message in a new create request (`"thread": {"type": "create"}`), with `system` and `tools` included.

**Problem 3.** The `thread` field looks like this:

```json
"thread": {"type": "continue"}
```

*Answer:* A 400, and one without an `error_code`, because `previous_message_id` is missing. A continue request that includes `system` or `tools` is rejected with no `error_code` as well, so handlers must cope with the field's absence.

**Problem 4.** On the Claude API, a thread was created with server-side `fallbacks`, and the next continue request drops that field.

*Answer:* A 400 with `thread_fingerprint_mismatch`. `fallbacks` goes on every request of a thread or on none, although its value may change. The general cure for this code is to hold the fixed fields steady or to open a new thread.